Neither `stop_details.type` nor `stop_reason.type` is guaranteed to mark every refusal in Claude Managed Agents. Each field can carry the value `refusal` when a safety classifier declines a turn, and either can be the only field that does. A handler that reads just one of them can therefore treat a refused turn as if it weren't refused. The Python lines below contrast two incomplete checks with the complete one, using the fields as parsed JSON:

```python
reason_says = stop_reason["type"] == "refusal"   # incomplete alone
details_say = stop_details is not None and stop_details["type"] == "refusal"   # incomplete alone

refused = reason_says or details_say             # complete
```